The `href` of the Claude sign-in button, in the Claude Platform OAuth beta, names a route on your own back end: the one that starts the sign-in. Anthropic's sample HTML sets it to `/auth/claude`, as in this shortened version, where the logo's SVG contents are left out:

```html
<a class="claude-button" href="/auth/claude">
  <svg ...>...</svg>
  Sign in with Claude
</a>
```

The value is a path on the application's server.